Someone holding only the abstract link to an arXiv paper, in the form `arxiv.org/abs/...`, does not have to find the PDF address before viewing the paper. That style of link auto-converts to the PDF URL when it is opened with the `/pdf-viewer:open` command, part of the PDF Viewer plugin that Anthropic publishes in the GitHub repository anthropics/knowledge-work-plugins.